**Q: I have a generic "skipped" error string that I use for all my tools. Can it cover the leftover actions when a computer use step fails?**

No, the wording isn't yours to choose there. The computer use tool and the browser use tool on the Claude API each define the exact text to return for calls you skip, so use the text that belongs to the tool in question. These two tools also fix how execution works. When Claude returns several of their member tool calls in one turn, known as a batch action, run the calls sequentially in the order they appear and stop at the first failure. Your generic string remains suitable for custom tools, where a skipped call takes a `tool_result` with `is_error: true` and a brief explanation.